**Telling an MCP server which thing is being completed**

When a Model Context Protocol (MCP) client requests autocompletion with `completion/complete`, it has to identify the target in `ref`. If the user is filling in a resource URI template such as `file:///{path}`, the client sends `{"type": "ref/resource", "uri": "file:///{path}"}`; the `uri` may be a URI or a URI template. If the target is instead a prompt such as `code_review`, the client sends `{"type": "ref/prompt", "name": "code_review"}`. MCP supports only these two forms, whose data types are `ResourceTemplateReference` and `PromptReference` respectively.